Before paying to find out where the wait in a Claude API workload comes from, a team has two places to look at no charge. Its own timing logs come first, with their per-call timestamps and `usage` objects. The code that builds requests and runs the agent loop comes second. Only the third option costs anything: making live calls and timing them spends real API money and needs approval beforehand. That billed step is the timed baseline run.